Marcus, a platform engineer at an insurance broker, pushed a faulty revision of one of his team's skills. He wants to inspect that one revision and throw it out while leaving the skill itself in place.

In the Claude API's beta Skills API, each skill version has its own path, built from two identifiers: `/v1/skills/{skill_id}/versions/{version}`. A GET request to that path is Get Skill Version and retrieves the specific version. A DELETE request to it is Delete Skill Version.

```
GET    /v1/skills/{skill_id}/versions/{version}
DELETE /v1/skills/{skill_id}/versions/{version}
```

Marcus fills in the skill's ID and the faulty version, confirms it with GET, and then sends DELETE. This endpoint is separate from Delete Skill, `DELETE /v1/skills/{skill_id}`, whose path names only the skill.